Nadia teaches a coding bootcamp and wants Claude Code to refuse to open when a student's machine lacks the course's tools. She wrote a check that runs at launch, prints an error and exits with code 2. The student saw the message, but the session began normally.

Her script is a SessionStart hook, meaning code that Claude Code runs at the start of a session. Exit code 2 blocks almost everywhere, but a few events ignore blocking entirely, and SessionStart and Notification are among them. SessionStart shows the hook's standard error to the user only. Notification ignores standard error. Both carry on regardless.

Nadia can keep the SessionStart check as a warning for students. To stop something, she needs an event that honors blocking, such as PreToolUse, which fires before a tool call and can block it with exit code 2.